An event organizer is assessing a possible festival site and needs separate looks at transport, local weather and nearby lodging. None of the three depends on another, yet his agents take them one at a time and the wait is long.

Parallel workflows, described in Anthropic's "Building Effective AI Agents" guide, address this. They distribute independent tasks across multiple agents simultaneously, and the results are merged or processed concurrently. The guide says the pattern excels when tasks require diverse perspectives or specializations, and that it enables significant speed improvements through concurrent processing. Independence matters: the guide advises avoiding parallel workflows when agents need to build on each other's work. Since the organizer's three questions stand apart, he can assign each to its own agent, run them at once and merge the results.